**Q: I do security reviews. What should prompt me to look hard at an agent's tools in Claude Managed Agents?**

Look whenever the agent reads text that someone outside your team can write. That text can instruct the agent to use a powerful tool it holds, so check both its tools and its credentials.

In Claude Managed Agents (beta), the inputs to flag are webpages, search results, support tickets, emails, uploads and repository files. Three others are easy to miss and count equally: end-user messages that your application relays, MCP server results, and custom tool results that carry outside text.

The powerful tools are `bash`, `write`, `edit`, `web_fetch`, `web_search`, any MCP or custom tool that writes or sends data, and any tool that uses a credential.